Traces have stopped appearing in an on-call engineer's observability tool, and she wonders whether someone switched them off and whether the earlier configuration has been lost as a result. Her organization uses the Anthropic Terraform provider, which is in public beta.

She can check the `anthropic_telemetry_destination` data source, which describes an OpenTelemetry destination identified by a `destination_id` of the form `tdst_...`. Its field `traces.enabled` is a read-only Boolean that says whether the destination receives traces. If it is false, that explains the silence. It also settles her second worry: a destination whose `traces.enabled` is false keeps its other settings, so the value false does not mean the rest of the configuration was cleared. This field is separate from the top-level `state` attribute, which says whether the destination receives deliveries.